To have Claude reason through a problem before its final reply, a Go program using the Anthropic SDK for the Claude API fills in one request field. That reasoning step is called thinking, and it changes the shape of the response: `ThinkingBlock` content comes first and the final `TextBlock` follows it. The field is `Thinking` on `anthropic.MessageNewParams`, and it takes an `anthropic.ThinkingConfigParamUnion`.

```go
adaptive := anthropic.ThinkingConfigAdaptiveParam{Display: anthropic.ThinkingConfigAdaptiveDisplaySummarized}

// inside the anthropic.MessageNewParams literal:
Thinking: anthropic.ThinkingConfigParamUnion{OfAdaptive: &adaptive},
```

The value shown selects adaptive thinking, the mode recommended for Claude 4.6+ models, in which Claude chooses when to think and how much.